**I'm writing a config validator for our Amazon Bedrock service. Which Claude models should it allow when compaction with preserved thinking is turned on, and which should it reject?**

Allow four: Claude Haiku 5.5, Claude Sonnet 5.5, Claude Opus 5.5 and Claude Fable 5.1. Those are the only models for which Amazon Bedrock's Messages API offers the feature, which lets thinking blocks in turns kept after an API-written summary stay valid. Its status there is beta.

Five models that the Claude API supports for the same feature aren't on Bedrock's list, so have the validator reject them: Claude Fable 5.2, Claude Opus 5.6, Claude Sonnet 5.6, Claude Mythos 5.2 and Claude Mythos 5.1. The required beta header is `compact-2026-09-04`.